**Q: If I hit an undocumented path through the Anthropic Python SDK, do I lose the retry settings I configured on my client?**

You keep them. The SDK is typed for the documented Claude API, but it can still reach undocumented endpoints through `client.get`, `client.post`, and the other HTTP verbs. Options set on the client, retries included, are respected on those requests.

```python
import httpx2
from anthropic import Anthropic

client = Anthropic(max_retries=5)

response = client.post(
    "/foo",
    cast_to=httpx2.Response,
    body={"my_param": True},
)

print(response.json())
```

Here `/foo` and `my_param` are placeholders for your own path and payload. The client's `max_retries=5` applies to this call, and `response.json()` reads the result.